**How do I stop a Claude Managed Agents session mid-run with cURL?**

Send a `user.interrupt` event to the session's events endpoint, `POST https://api.anthropic.com/v1/sessions/$SESSION_ID/events`. This is the same endpoint that accepts user messages. In this request, the event object holds its `type` field and nothing else, wrapped in an `events` array. Managed Agents is in beta, so the call includes the `managed-agents-2026-04-01` beta header:

```bash
curl -X POST https://api.anthropic.com/v1/sessions/$SESSION_ID/events \
  -H "Content-Type: application/json" \
  -H "x-api-key: $ANTHROPIC_API_KEY" \
  -H "anthropic-version: 2026-10-21" \
  -H "anthropic-beta: managed-agents-2026-04-01" \
  -d '{"events": [{"type": "user.interrupt"}]}'
```

Replace `$SESSION_ID` with the ID of the running session, which looks like `sesn_abc123`.